**Q: I assume teams that ship AI agents generally know whether a newly released model made their product better. Does Anthropic see it that way too?**

No, Anthropic says the opposite. Its description of the webinar "Evals for AI Agents: How Product Builders Get the Most Out of Every New Model" states: "Most teams shipping AI agents can't tell whether a new model actually improves their product." That is Anthropic's own claim about most teams, and it sets up the problem the session addresses. The on-demand webinar, run by Anthropic's Applied AI team, covers evaluating AI agents, including how to decide quickly whether a new model release is worth adopting for your product.